**How many tools does the SignNow MCP server give Claude? Names?**

Sixteen. The SignNow MCP server, which connects Claude to a SignNow account for eSignature work, lists 16 tools on its Claude marketplace page. Two of them are listing tools, `list_all_templates` and `list_documents`. For sending there are `send_invite` and its template counterpart, `send_invite_from_template`. The set also has `create_from_template` and `update_document_fields`. The other ten are six tools for embedded workflows, whose names begin with `create_embedded_`, and four retrieval tools, whose names begin with `get_`. Users don't need the names in daily work, since they describe what they want to Claude in plain language.